A Claude Enterprise organization that wants some roles left out of Inference hooks, the feature that holds requests for a verdict from the organization's AI security server, has to build an exclusion list. That list begins empty, so all governed requests get inspected, except when **Inspect** is on **Only selected roles**. To add roles, go to **Who is inspected** and turn on the one switch that controls that section, **Limit by role**. **Inspect** then opens at **Everyone except excluded roles**, with the role selector for exclusions under it.